Fatima builds a tool for an architecture studio that collects product spec sheets from manufacturers' websites. She wants to know which events in the browser are reported as changes, especially around files being fetched and new tabs appearing.

The beta Messages API of the Claude platform defines a type for this, `BetaBrowserStateChange`, and it is one of four kinds. `BetaBrowserStateChangeTabOpened` covers a tab being opened. The other three concern downloads: `BetaBrowserStateChangeDownloadStarted`, `BetaBrowserStateChangeDownloadCompleted` and `BetaBrowserStateChangeDownloadFailed`.

For Fatima's spec sheets, the split matters because a download's start, its completion and its failure are separate kinds of change. A started download is a different kind from a completed one, so her code should treat them as different cases. Handling every possible value of `BetaBrowserStateChange` in the beta Messages API means writing four branches, one for the opened tab and three for downloads.